**Can a teammate without the admin role run our Google Cloud Storage setup calls?**

Q: Our infrastructure engineer handles Terraform, but she isn't an admin in our Anthropic organization. Could she use her own login for the Admin API steps that register and activate a Cloud Storage bucket for Enterprise Frontier Safeguards?

A: Not with that account. Enterprise Frontier Safeguards (EFS) is in beta, and its customer-owned storage keeps a workspace's Sealed Safety Data in a bucket in your own cloud account. Each Admin API request for setting it up on Google Cloud Storage has two credential requirements. The request must carry an access token with the `org:admin` scope, and the account behind that token must have the admin role. Both apply to every request in the setup, whether it comes from cURL, the `ant` CLI, or an SDK.